**My Activity Feed exporter stops when a page has fewer items than `limit`. That's the end of the data, isn't it?**

Not necessarily. In the Compliance API, an Activity Feed page can hold fewer than `limit` activities, so keep paging until `has_more` is `false`.

This warning accompanied a change from December 8, 2026. Compliance API keys restricted to one organization began returning more of the Activity Feed: sign-ins, sign-outs, and changes to the parent organization's security settings. The change reached parent organizations gradually, so a single-organization key might not have shown the extra activities on that date. Keys for the parent organization returned the same activities as before.